Findings organized by jurisdiction, drawn from a search across regulatory sources and case law, are the stated output of a research feature on the Claude Marketplace. The feature is the legal research capability of Legora, a Claude-powered legal work platform. Legora's listing words it this way: "Search across regulatory sources and case law, and get findings organized by jurisdiction."